# Worked example: checking a login form with Claude Code and Chrome

A developer has just changed the validation on a login form, and the app runs on localhost:3000. She has the Claude in Chrome extension installed, is signed in with `/login` on a Pro plan, and starts a local CLI session:

```bash
claude --chrome
```

To see what Claude can do in the browser, she runs `/mcp`, selects `claude-in-chrome`, and then selects **View tools**, which lists the browser tools.

Her first request tests the change:

```text
I just updated the login form validation. Can you open localhost:3000,
try submitting the form with invalid data, and check if the error
messages appear correctly?
```

Claude goes to the local server, works the form, and reports what it observes.

Next she wants to know whether the dashboard loads cleanly. Console logs can be verbose, so she names what to look for instead of requesting all of the output:

```text
Open the dashboard page and check the console for any errors when
the page loads.
```

Claude reads the console messages and can narrow them to particular patterns or error types.

Before the next task she considers `/clear`. The tabs Claude opened belong to this session, as does any other tab in the Chrome tab group that the extension created for them. In a local session `/clear` closes the tabs still tied to it, even those showing a page. Pages survive if an agent of the session, such as a background subagent, is still running on her machine. In VS Code on Claude Code v2.1.347 or later, an existing tab chosen from the `@browser:` list also stays open. Neither case applies, so she finishes reading the dashboard first.